Weather data for the Rust MCP (Model Context Protocol) tutorial server arrives as JSON from the National Weather Service, with camelCase keys like `areaDesc` and `windSpeed`. The server's structs use snake_case names, so each such field carries a `#[serde(rename = ...)]` attribute inside a struct deriving `Debug` and `Deserialize`. The API address `https://api.weather.gov` is stored in `NWS_API_BASE`, and `"weather-app/1.0"` in `USER_AGENT`.

```rust
#[derive(Debug, Deserialize)]
struct ForecastPeriod {
    name: String,
    temperature: i32,
    #[serde(rename = "temperatureUnit")]
    temperature_unit: String,
    #[serde(rename = "windSpeed")]
    wind_speed: String,
    #[serde(rename = "windDirection")]
    wind_direction: String,
    #[serde(rename = "detailedForecast")]
    detailed_forecast: String,
}
```